**Mixing background custom tools with API-run tools**

One request to the Claude Messages API can include a slow custom tool that you complete later, next to tools that the API runs or that Claude's code invokes. The combination is permitted, but only the direct custom tool call can be marked `"running"` under async tools. Three features are excluded from async calls: server tools, the MCP connector and programmatic tool calling. For a slow custom tool, setting `allowed_callers` to `["direct"]` or omitting it makes Claude call the tool directly, so the call can be async.